When a reply that Claude is writing in Claude Code gets cut off by the API's output content filter, the session shows a line whose text the API itself supplies:

```text
API Error: Output blocked by content filtering policy
```

To continue, reword the message you just sent or come at the problem another way. If you want to return to an earlier point in the conversation, `/rewind` or a double press of Esc lets you go back to a checkpoint that precedes the blocked turn.